Hannah organizes a community book swap and wants the email-agent demo from anthropics/claude-agent-sdk-demos to keep a list of offered titles along with a total. Before writing any display code, she needs a place to declare what the data looks like and what it contains at the start.

That place is a UI state template, the first piece of the demo's UI State and Components System. It is a TypeScript file in `agent/custom_scripts/ui-states/` that imports the `UIStateTemplate` type from `'../types'` and exports a `config` with `id`, `name`, `description` and `initialState`:

```typescript
// agent/custom_scripts/ui-states/my-state.ts
import type { UIStateTemplate } from '../types';

interface MyState {
  items: Array<{ id: string; name: string }>;
  count: number;
}

export const config: UIStateTemplate<MyState> = {
  id: 'my_state',
  name: 'My State',
  description: 'Description of what this state represents',
  initialState: {
    items: [],
    count: 0
  }
};
```

Each book fits as one entry in `items`, and `count` holds the total.